**Unwrap: a customer feedback plugin for Claude**

Unwrap is a plugin in the Claude marketplace, listed at claude.com/marketplace/plugins/unwrap under the one-line summary "Search and analyze customer feedback." The listing page carries an "Add to Claude" link, from which a user can add the plugin to Claude.

The description on the listing names three kinds of work. First, a user can pull in customer feedback themes and anecdotes. Second, that feedback can be filtered by metadata. Third, the user can analyze trends with issues over time. These are the listing's own claims about what Unwrap does once it has been added.

Beyond analysis, the listing states what the feedback is meant to be used for. It invites users to take their customers' feedback and build roadmaps, PRDs (product requirements documents) and more from it, and it describes these outputs as data backed. The listing therefore presents retrieval, filtering and trend analysis alongside the planning documents that draw on them.

Unwrap's page also names the plugin's tools, 24 in total. The list opens with `list_views`, `get_started` and `list_feedback_integrations`, and further down it includes `plot_chart` and `leave_feedback`. Each tool appears on the page by name only, so the short description is the listing's one account of how the plugin is intended to be used.